Standalone Claude Console organizations, those without a parent organization, have limited options on the Claude Compliance API. They cannot create a Compliance Access Key, so any error fix that calls for one does not apply to them. They can still query the Activity Feed (`GET /v1/compliance/activities`) using a Console Admin API key, on the condition that the key was created while the Compliance API was enabled.